Whether ums and large pauses could be cut accurately with ffmpeg, and how transcription such as Whisper works, were early questions put to Claude during one video project. The person asking knew that code-based editing and transcription were within Claude's abilities but doubted whether the accuracy would suffice. He was Anthropic's Thariq Shihipar, editing the Claude Fable launch video, an episode he describes in "A field guide to Claude Fable 5: Finding your unknowns" (July 6, 2026).